**How to choose the right level of specificity with the icd10-cm-skill**

In Anthropic's Claude for Healthcare plugin, the icd10-cm-skill turns clinical notes into billable ICD-10-CM diagnosis codes. It identifies specificity, meaning how detailed the chosen code is, as the place where most miscoding happens. Its instructions to Claude can be followed as a procedure for each diagnosis.

1. **Use the detail the note gives.** When the clinician writes "acute on chronic systolic heart failure", the code is I50.23 and not I50.9. The skill holds that under-coding documented detail loses exactly as much as over-inferring.

2. **Add nothing the note leaves unstated.** Chronicity, severity grades, laterality, episode type and links between diabetes and a complication must not be inferred. An ulcer code with a severity character, such as L97.x1x "limited to breakdown of skin", needs a note that actually stages the depth. Without that staging, use unspecified severity, L97.x19.

3. **Choose unspecified when no subtype appears.** Codes such as .9, .50 and .909 are the correct answer for an undetailed note, not a fallback or a failure. Asthma without a severity is J45.909, psoriatic arthritis without a subtype is L40.50, type 2 diabetes with no complication linked in the note is E11.9, and hepatitis C without documented chronicity is B19.20.

4. **Commit to one code.** For a single diagnosis, never list sibling codes, candidate alternatives, or a category together with its children. Being torn between two codes means the documentation is undetailed, and the unspecified code wins.

5. **Carry the code to full billable length.** A bare category such as J45, F32, E11 or N20 is not billable on its own and must never be output.